**The `cache_creation` object in a usage row**

`cache_creation` is an object, not a single number, in each usage row returned by `GET /v1/organizations/analytics/usage_report`. It splits the input tokens used for cache creation into two fields, `ephemeral_1h_input_tokens` and `ephemeral_5m_input_tokens`:

```json
"cache_creation": {
  "ephemeral_1h_input_tokens": 0,
  "ephemeral_5m_input_tokens": 0
}
```

The endpoint belongs to the Claude API's legacy Claude Enterprise usage and cost reports and requires an API key with the `read:analytics` scope. New integrations are directed to `GET /v1/organizations/analytics/usage` in the Usage and Cost Analytics API.